**I have a huge pile of prompts to run through Claude overnight and nobody's watching the output live. Should I stream each one?**

Batch processing is the better match. It handles large volumes of Claude requests asynchronously, and it is meant for cases where you don't need real-time responses, which describes your overnight job.

Streaming solves a different problem. Setting `"stream": true` on a Messages API request delivers one response incrementally, which lets you process text as it arrives. It also matters for requests with large `max_tokens` values, where the SDK requires streaming to avoid HTTP timeouts. For many requests with no one waiting on them, use batch processing.